A developer running a recipe-suggestion service on Claude Platform has a workspace where Anthropic stores none of her prompts or responses. She now wants to add her own encryption key to that same workspace and finds that the two arrangements don't combine.

The workspace is under legacy zero data retention (Legacy ZDR), and the feature she wants is customer-managed encryption keys (CMEK). On Claude Platform, CMEK and Legacy ZDR can't share a workspace. The reason follows from what each one does. CMEK encrypts stored data, while under Legacy ZDR on Claude Platform Anthropic doesn't store prompts or responses.

To use her key, she needs a different kind of workspace: one with Standard data retention (30 days), or one that uses Enterprise Frontier Safeguards (EFS), which is in beta.